**Q: We export OpenTelemetry from Claude Code. Can we see when a tool call got blocked or needed approval?**

Look for the `claude_code.safety_event` event, which Claude Code 2.1.307 (October 21, 2026) added to its OpenTelemetry events. One event is emitted for each tool call that was stopped, prompted or sent back, so it covers more than outright blocks. Five mechanisms can be behind it: a permission rule, auto mode, a safety check, a hook, or the sandbox. A call that a hook sends back counts, and so does a call for which a permission rule raises a prompt. The event arrived in 2.1.307, so confirm the version on your team's machines with `claude --version`.